Dana owns a small bakery with an online shop, and her ad results live in a file called campaigns.xlsx. She has been typing rows of numbers into Claude by hand, which is slow and invites typos.

There is no need to retype anything, because Claude accepts the file itself. Dana has two ways to attach campaign performance data such as an XLSX spreadsheet. She can click the (+) button in the chat bar and browse through her files to pick it, or she can drag the file from its folder and drop it into the chat box area. Either way, she then writes her question about which campaigns and channels are working, and Claude analyzes the uploaded data alongside it.